**"Keep old code working": compatibility rules in anthropic-sdk-python**

"Keep old code working" is a rule in the Anthropic Python SDK's CLAUDE.md with three parts. A rename or removal keeps an alias. A behaviour change that users could depend on waits for a deprecation cycle or the next major version. New implicit behaviour ships with a way to turn it off. The same file says a major version is rare and a maintainer's call; a small, technically breaking change doesn't warrant one, and its compatibility impact is described in the PR instead.